**Adding a new settings file while Claude Code is running**

Imagine starting Claude Code in a project that has no settings folder yet, then making the folder and a settings file inside it a few minutes later. The running session loads that file. For other locations the rule is narrower, and a newly created settings file is loaded if its folder was already present at session start. The location that gets the looser treatment is the project's `.claude/` folder.